Short-term Bedrock API keys remain usable for a Specialized Access customer in Anthropic's Cyber Verification Program, as long as they expire within 12 hours or the length of the Bedrock session, whichever is shorter. IAM user access key pairs, made of an access key ID and a secret access key, are otherwise barred on Amazon Bedrock. Azure AI Foundry on Microsoft Azure excludes API keys along with exported service principal client secrets or certificates, and Google Vertex excludes downloaded service account JSON key files. These per-platform rules belong to the Credential Management requirement.